**Listing the same network twice in `ip_ranges`**

When two entries in `ip_ranges` describe one and the same network, the beta IP Allowlist of the Claude API answers with HTTP status 400. To find the repeated network, a caller reads the string field `ip_range` in the error's `details`, where the network is given in normalized form. The error that carries this field is identified by its code:

```
error_code: "ip_allowlist_duplicate_range"
```